**Q: We put "always run the tests" and "don't touch test files" in our CLAUDE.md. Going by Anthropic's AI-native SDLC playbook, that's enforcement, right?**

A: Not in the guaranteed sense. In the playbook's feedback-loop play, where a Claude session checks its own work before an engineer sees it, the instruction does live in CLAUDE.md. But the playbook lists two controls as enforced: verification before a task is reported done, and a block on the agent editing test files during a fix. Where an organization wants those guaranteed, it implements both as hooks, which are guardrails that allow or block an action as Claude works. For the test-file rule, the playbook names one alternative: check the diff in review and reject any change that touches a test.